**On the EFS application page, is "Setup isn't open for this organization yet" the same as "Not eligible yet"? Both read like rejections to me.**

They differ, and the first one is not a rejection. Both appear on the Enterprise Frontier Safeguards (EFS, in beta) application page in Anthropic's Verification Portal.

**Setup isn't open for this organization yet** means that you are approved, but this particular organization can't accept the terms. Click **Contact support**.

**Not eligible yet** means that Anthropic either didn't approve the application or that an earlier approval has ended. Check whether the page says when you can reapply. If it does, wait until then and click **Apply again**. If it gives no time, click **Contact support**.